**Why a deployment is paused**

A Claude Managed Agents deployment reports a computed `status` of either `active` or `paused`. For a deployment whose `status` is `paused`, the Anthropic Terraform provider also gives the cause, in one of two nested variants named `manual` and `error`. A deployment that is not paused has null in that place. This read-only attribute of the `anthropic_beta_deployment` data source is called `paused_reason`.

```text
paused_reason.error
paused_reason.manual
```